A bike shop owner named Devon switched to a new sales system ten months ago, so he has about 300 days of records. He wants his summer order of tubes and tires scaled up from that data.

The inventory-planner skill in Anthropic's Small Business plugin would not have Claude do that calculation. Its seasonality reference sets a threshold: "Adjust only with at least 400 days of history." Four hundred days covers a full year plus enough overlap to compare the same weeks year over year, and Devon's 300 days fall short of that.

Below the threshold, Claude is told not to compute a multiplier, meaning a number that scales the current sales rate up or down for the season. The instruction is to ask the owner instead. Devon would be asked how tubes and tires move in summer, and his answer would size the order.